Paying for routing and getting no saving back is the predictable outcome when a router between models faces nothing but difficult cases. With no easy requests to divert, each case ends up at the large model, and the overhead of deciding where to send it adds to the bill. A developer cutting costs on a Claude app who sees this result has tested a difficulty router on a hard subset, when its savings appear only on the full distribution of traffic.